Skills stand apart from Claude Code's other customization options because they are automatic and task-specific at once. CLAUDE.md files load into every conversation regardless of the task, and slash commands have to be typed explicitly. A skill, a folder of instructions defined in `SKILL.md`, activates without being invoked and does so only when it matches the request.